A biotech lab's scheduling service deploys through Argo CD, and its engineer must take down a breached workload from the cluster. The workload is the stack for an MCP tunnel in Claude Enterprise, which the Owner has now archived.

The Helm stop sequence for a compromised tunnel runs only after archiving, and it cuts open calls:

```bash
kubectl delete deployment,replicaset -n mcp-tunnel -l app.kubernetes.io/instance=mcp-tunnel --cascade=orphan
kubectl delete pod -n mcp-tunnel --grace-period=1 \
  -l app.kubernetes.io/instance=mcp-tunnel,app.kubernetes.io/component=gateway
helm uninstall mcp-tunnel -n mcp-tunnel
kubectl -n mcp-tunnel get pods
```

Argo CD follows this sequence with two changes: automated sync is turned off first, and the `helm uninstall` line is left out. An install made with `kubectl apply` omits that line too. Any other install name replaces `mcp-tunnel` throughout. The last command lists the pods that remain, so the engineer can see whether the sequence needs another run.